Someone who has built up journals, research files, or a collection of notes may suspect that recurring themes and links between ideas are buried in them. Claude can analyze that material and bring out the connections, themes, and patterns that the writer may have overlooked. This use is known as personal knowledge synthesis, and it is done in Claude Cowork, available on Pro, Max, Ultra, Team, and Enterprise plans.